**Retrieving Zoom whiteboard sessions and activity**

To download a whiteboards activity file from Zoom, call `GET /whiteboards/sessions/activity/download/{path}`. Whiteboard sessions are listed by `GET /whiteboards/sessions`, and a particular session's activities come from `GET /whiteboards/sessions/{seesionId}`. That last parameter name is written `seesionId` in the reference that the Zoom plugin for Claude keeps for the Zoom Whiteboard API. The same reference files all three of these calls under the Archiving tag.